**I'm a tech lead weighing a move from Auth0 to Descope, and I won't be writing the code. I assume the migration skill in Claude's Descope plugin is only for hands-on developers?**

No, it is meant for you too. The `auth0-to-descope` skill in the Descope plugin for Claude is described as the one to use "whenever anyone asks about migrating from Auth0 to Descope," and its description names two audiences: a developer doing the migration themselves and a technical lead evaluating the move. Questions at the evaluation stage fall within its stated scope, just as questions from the person carrying out the Auth0 migration do.